**To sample one pixel from a Zoom raw video frame, I can use `y * width + x` as the index in all three buffers, right?**

No, that index only works for the Y (brightness) buffer, which is full resolution. Frames from the Zoom Windows Meeting SDK are YUV420 (I420), where the U and V color planes are subsampled 2x2. Those planes are half as wide and half as tall, so both coordinates and the row width are halved. The Zoom plugin's raw video capture guide reads the pixel at (x, y) this way, with the pointers coming from `GetYBuffer()`, `GetUBuffer()` and `GetVBuffer()`:

```cpp
unsigned char yValue = yBuffer[y * width + x];
unsigned char uValue = uBuffer[(y/2) * (width/2) + (x/2)];
unsigned char vValue = vBuffer[(y/2) * (width/2) + (x/2)];
```